An operations analyst at a marketing agency keeps a spreadsheet of what colleagues have added to, changed in or removed from their Claude skills. She updates it from chat messages, and it is always out of date.

She can build it from the Compliance API's activity feed, `GET /v1/compliance/activities`, which records six skill events:

- `claude_skill_created`
- `claude_skill_deleted`
- `claude_skill_enabled`
- `claude_skill_disabled`
- `claude_skill_replaced`
- `claude_skill_security_scan_completed`

Passing these values in the `activity_types[]` query parameter narrows the feed to them. Every one has `skill_id` and `skill_name` fields for identifying the skill, though both are optional and may be `null`, so her import needs a fallback for blank cells.

One gap would remain. For a skill that works as a plugin, the feed records a `claude_plugin_*` activity instead, such as `claude_plugin_created`. Her filter needs those types too, or such skills never reach the spreadsheet.